Mei is moving a recipe assistant from Anthropic's Text Completions API to the Messages API. The old code glued standing instructions onto the front of one long string, and she isn't sure where those instructions belong now.

Those standing instructions are the system prompt, and the two APIs take it differently, according to the evaluation answers in the Claude Cookbook guide "Retrieval augmented generation" (July 2, 2024). In the Text Completions API, the system prompt is text placed before the first `\n\nHuman:` turn:

```
"You are a cooking assistant.\n\nHuman: What can I make with lentils?\n\nAssistant:"
```

The Messages API has a dedicated `system` parameter in the request. Mei should lift the sentence "You are a cooking assistant." out of the prompt string and pass it as the value of `system`.